Claude Code's bash sandbox, announced by Anthropic on October 8, 2025, is built on top of OS-level primitives such as Linux bubblewrap and macOS seatbelt, which enforce its restrictions at the operating system level. The restrictions cover Claude Code's direct interactions and also extend to any scripts, programs or subprocesses that a command spawns. The sandbox enforces both filesystem isolation and network isolation.